**Q: Okay, I'm stumped. I open my Zoom App inside the Zoom client and all I get is an empty panel, with no message at all. Where do I even start looking?**

Start with the app's domain allowlist, the list of domains the app is permitted to load from. The Zoom Apps architecture guide in the Zoom plugin for Claude states that the Zoom client will only load URLs from domains in that allowlist. Without the allowlist configured, the embedded browser shows a blank panel with no error, which matches what you describe.

Check that your app domain is listed, along with any CDN domains and any API domains your frontend calls directly. The setting is at Marketplace -> Your App -> Feature -> Zoom App -> Add Allow List.